**Case notes in Claude: allowed or not?**

*Nonprofit caseworker, organization Claude account. Can client names and case notes go in?*

They can, within your organization's AI use policy, but expect to ask before you start. The policy template in Claude Academy's nonprofit tutorial, which covers the Team and Enterprise plans, classes client-identifying information such as names and case notes as an "ask-first" item. Ask-first means you bring the use case to the policy owner, agree on guardrails together, and have the decision written down. For some programs being identified as a client is itself sensitive, so the policy owner may make client names off-limits. Health and disability details in those notes stay out unless your organization has the HIPAA-ready version of Claude, which is Enterprise only.